**Q: Which method on the TypeScript tool runner finishes the run? Autocomplete isn't helping me.**

You don't need a method. In the Claude TypeScript SDK, the object returned by `client.beta.messages.toolRunner({...})` can itself be awaited, and the result is Claude's last message. The tool runner is a beta helper that runs your tools and sends their results back automatically. In this example `getWeatherTool` and `calculateSumTool` are tools you have already defined:

```typescript
const client = new Anthropic();
const runner = client.beta.messages.toolRunner({
  model: "claude-opus-5-6",
  max_tokens: 1024,
  tools: [getWeatherTool, calculateSumTool],
  messages: [{ role: "user", content: "Weather in Paris, and 15 + 27?" }]
});

const finalMessage = await runner;
for (const block of finalMessage.content) {
  if (block.type === "text") {
    console.log(block.text);
  }
}
```

The type check limits the logging to text blocks.